# Questions about special computers in a Claude Desktop move to Claude Enterprise

These answers apply to fleets moving Claude Desktop from a cloud provider to Claude Enterprise. The app on the cloud provider is called Claude (third-party).

**Can we reinstall Claude on Windows 10 to get the new version?**
Not if it's the MSIX install. On Windows versions earlier than Windows 11 (build 22000), uninstalling or resetting that install can delete the Claude (third-party) data, which is what the migration brings over. Perform an in-place update.

**Do Linux computers follow a different procedure?**
The steps are the same, though Claude Desktop on Linux is in beta. Write the keys as JSON in `/etc/claude-desktop/managed-settings.json`, a file owned by root.

**What happens if that Linux file has the wrong owner or permissions?**
Claude ignores all of its keys when the ownership and permission rules aren't met.

**Does Linux need anything besides the file?**
Yes. Claude relies on an unlocked desktop keyring to protect what it saves, so provide one on each computer. GNOME Keyring and KDE Wallet are examples.

**A user just got a new laptop and brought their work with a Claude Desktop export. Is the usual minimum version enough?**
No. The general minimum is 4.16336.0, but this laptop needs 5.11492.0 or later before the configuration change.

**What would an older release miss from that export?**
It wouldn't migrate the export's scheduled tasks, any exported projects that contain no sessions, or project instructions that the user accepted.